An IT administrator at a school district gets `502 No route configured for host` when testing Claude's access to an internal server, even though her list of destinations looks right. The proxy log shows `no route for host`.

In the Anthropic MCP tunnel created by the mcp-tunnels plugin's `/create-docker-mcp-tunnel` command, this points to `tunnel_domain` being missing or wrong in `config/mcp-proxy.yaml`. The setting is required: mcp-proxy, Anthropic's proxy, strips that domain from the incoming hostname to find the subdomain it looks up in `routes`. The value must be the exact domain shown on the tunnel detail page in the Claude Console, which looks like `abcd1234.tunnel.anthropic.com`.

```yaml
tunnel_domain: <TUNNEL_DOMAIN>
```

She substitutes the real domain and then restarts the proxy, because it does not hot-reload its config:

```bash
docker compose restart mcp-proxy
```